# Wider Google scopes change what a server needs

Samuel administers Claude Desktop on third-party (3P) with Claude Models on Google Cloud (Anthropic managed). After he broadened the permissions that users grant at Google sign-in, sessions on the team's Windows server stopped starting.

These are SSH remote sessions, in which Claude Code runs on an SSH host. With this provider, a credential helper works remotely, and so does in-app Google sign-in with **Google OAuth scopes** empty or no wider than the default. In-app sign-in with wider scopes, a credentials file or gcloud sign-in needs a Linux or macOS host with a sign-in on the host, and is refused on Windows. A credentials file must also be below the user's home directory on the device.

Samuel empties the scopes setting again. Before Claude Desktop 20.12914.0, in-app Google sign-in is refused and these Google sign-ins on the host don't work.